**When my Claude Code plugin command delegates to an agent, what should the prompt spell out beyond the agent's name?**

The "Agent Integration" example in the plugin-dev command-development skill, from Anthropic's claude-plugins-official repository, adds two things: a defined scope and a list of resources. In `commands/deep-review.md`, the code-reviewer agent's scope has five parts: static analysis for code smells and anti-patterns, a security audit, a performance review, a best practices check and a documentation check. The command then lists the plugin resources that the agent has access to, each by a path built on `${CLAUDE_PLUGIN_ROOT}`, the variable for portable paths to plugin files:

```markdown
The agent has access to:
- Plugin's linting rules: ${CLAUDE_PLUGIN_ROOT}/config/lint-rules.json
- Security checklist: ${CLAUDE_PLUGIN_ROOT}/checklists/security.md
- Performance guidelines: ${CLAUDE_PLUGIN_ROOT}/docs/performance.md
```